**What exactly is the "key" for an entry in Claude's prompt cache? The text of the block I marked?**

It is more than that block. The entry is a hash of the whole prefix, from the start of the prompt through the block carrying `cache_control` (the breakpoint). Take this `system` array in a Messages API request:

```json
"system": [
  { "type": "text", "text": "You answer questions about our bike catalog." },
  {
    "type": "text",
    "text": "<full catalog text>",
    "cache_control": { "type": "ephemeral" }
  }
]
```

The hash covers both blocks. Because it is cumulative, rewording the first sentence gives a different hash on the next request even though the catalog is untouched. Editing the catalog block itself has the same effect.